A `NoMethodError` while printing a Claude API reply in Ruby points to `.text` being called on a block that isn't a TextBlock, for example a ThinkingBlock or ToolUseBlock. A guard fixes this, provided it compares against the Symbol `:text`; the Anthropic Ruby SDK reports block types as Symbols, so `"text"` is the wrong value to test. The mixed array being iterated is `message.content`.

```ruby
message.content.each { |block| puts block.text if block.type == :text }
```